`span.outcome_evaluation_start` signals, in Claude Managed Agents (beta), that evaluation of an outcome has begun; an outcome is what `user.define_outcome` gives the agent to work toward. Heartbeats follow as `span.outcome_evaluation_ongoing` while the evaluation is underway. Each cycle then closes with `span.outcome_evaluation_end`, whose result decides what happens next. With `needs_revision`, a further cycle follows. The terminal results are `satisfied`, `max_iterations_reached`, `failed` and `interrupted`.